A ninth-grade physical science teacher describes a student who seems to be missing ideas from several years back, not just the previous unit. She wonders whether an adjusted worksheet can close a gap that size, or whether the plan will pretend it can.

The `k12-lesson-differentiation` skill, in Anthropic's anthropics/k12-teacher-skills repository, addresses this in its science reference. If the inferred gap for a below-level student is wider than one within-band conceptual step, the skill tells Claude to add a flag to the Next Steps block, one of the closing parts of the teacher's lesson plan. The flag says that Tier 2/3 support may be needed beyond lesson-level differentiation. The wording is conditional: support "may be needed." The condition is the width of the gap, so a gap of a single conceptual step does not call for the flag.